**Q: When does the clock on a Claude API cache entry count against me? I log the time from one response finishing to my next request and use the mean to choose a duration.**

That method has two flaws. The first is the interval: generation time counts against the TTL (the cache entry's lifetime), so measure from the start of one request to the start of the next. A long response followed by a brief pause can be a much bigger gap than your log shows.

The second is the mean. Choose between the default and the 1-hour duration from the distribution of those start-to-start gaps. A workload mixing rapid-fire requests with multi-hour silences may average out to something under an hour while having almost no gaps there, and the 1-hour duration would then prevent few misses.